Cloud scheduled tasks, formerly called routines, are a Claude Code feature for recurring work that runs in the cloud. Because they do not execute on your machine, they keep running even when your computer is off. In addition to a schedule, API calls or GitHub events can trigger them. You can create one from the web, from the Desktop app, or by running this command in the CLI:

```
/schedule
```